# Troubleshooting Claude Code GitLab CI/CD jobs on cloud providers

These checks apply to Claude Code GitLab CI/CD (beta) when it runs on Amazon Bedrock or Google Cloud's Agent Platform.

**The job cannot find `claude` after installing it.** In the `node:24-alpine3.21` image used by the Amazon Bedrock example, `~/.local/bin` is not on PATH, yet the installer places the binary there. Confirm that `before_script` contains all three lines in this order:

```yaml
- apk add --no-cache bash curl jq git aws-cli
- curl -fsSL https://claude.ai/install.sh | bash
- export PATH="$HOME/.local/bin:$PATH"
```

**AWS does not accept the job's OIDC token.** GitLab creates `GITLAB_OIDC_TOKEN` from the job's `id_tokens:` block. Compare the block's `aud` field with the audience set on the IAM OIDC identity provider in AWS, since the two have to match. The value below is only an example, and a GitLab instance URL is one possible audience.

```yaml
id_tokens:
  GITLAB_OIDC_TOKEN:
    aud: https://gitlab.example.com
```

**The model ID looks wrong for Amazon Bedrock.** Check for the region-specific prefix. An ID such as `us.anthropic.claude-sonnet-4-6` shows the expected form. The model reaches Claude Code through the job configuration or the prompt, if the workflow supports that.

**Google Cloud authentication is misconfigured.** Inspect `GCP_WORKLOAD_IDENTITY_PROVIDER` first. It must hold the provider resource name with no `//iam.googleapis.com/` prefix:

```text
projects/123456789/locations/global/workloadIdentityPools/my-pool/providers/my-provider
```

Next, verify that `GCP_SERVICE_ACCOUNT` contains the service account's email and that `GCP_PROJECT_ID` contains the Google Cloud project ID.